Suppose a text arrives asking someone to bring dessert to a Saturday potluck for about 15 people. That person can have the conversation located and read, suitable desserts researched online, and a note saved with the recipe and a shopping list arranged by section of the store. All three steps happen in one request to Claude, provided Messages and Apple Notes are connected through the extensions of Claude for Desktop on a Mac.